**Q: I assumed the Executive Summary in the ic-memo skill only describes the company and that the recommendation and risks are held back until the end of the memo. Is that how it works?**

No. In the format set by the ic-memo skill in Anthropic's anthropics/financial-services repository, the Executive Summary of an investment committee memo already carries the recommendation and headline returns, along with the top 3 risks and their mitigants. It also gives the company description, the deal rationale and the key terms, all on 1 page. Risks and the recommendation get their own treatment later, in sections VIII (Risk Factors) and IX (Recommendation), but a committee member meets both on the opening page.